**The client ID of a deleted Linked billing app**

The client ID of a Linked billing app stops working when the app is deleted. Deletion also revokes every OAuth token and causes requests that bill a customer to be refused. Offering Linked billing again requires creating a new app, which gets a new client ID and starts in testing. Each customer has to link the new app, and earlier spend caps don't carry over. This applies to Claude Platform OAuth, a beta service.